**Q: We're pretty new to all this. We tried adding our Google Cloud Storage bucket as External Storage and got back `provider_not_allowed`. I thought GCP was one of the options?**

It is one of the options. On the Claude API's beta Create External Storage endpoint, `provider_config.type` can be `"aws"` for an Amazon S3 bucket or `"gcp"` for a Google Cloud Storage bucket. The `provider_not_allowed` code, returned with HTTP 400, says that this request can't use External Storage on the cloud provider you chose. The code itself doesn't give the cause, but the error's message explains why, so print the full response body and read that text. You'll find the code in `error.details.error_code` of the same body.